Grace manages a nonprofit's programs and loses her first half hour each day checking what is waiting on her. A morning brief in Claude Tag, a scheduled routine that posts to her alone, covers this and takes about 10 minutes to set up.

She opens a direct message (DM) with Claude and says hello, following the prompt if it asks her to connect her Claude account. Next she names the channels where her work happens and the people whose messages matter most. Alternatively, she can send:

```
@Claude search the workspace and tell me what you find about me, my work and my priorities, then propose the channels you should watch for me.
```

Claude returns a proposed list of channels to follow. Finally, Grace requests the brief in one message stating when, what to watch, and what to bring back.